`zoomSdk.config()` is the first SDK call in the Zoom plugin's example for detecting breakout room changes. The example imports `zoomSdk` from the `@zoom/appssdk` package, then passes `config()` three capabilities, `getMeetingUUID`, `getMeetingContext` and `onBreakoutRoomChange`, together with `version: '0.16'`. The example appears in the breakout room guide of the plugin's zoom-apps-sdk skill.

```javascript
import zoomSdk from '@zoom/appssdk';

await zoomSdk.config({
  capabilities: [
    'getMeetingUUID', 'getMeetingContext',
    'onBreakoutRoomChange'
  ],
  version: '0.16'
});
```